**Q: Is a 30-day reminder enough for registration and insurance renewals, going by the grant-rfp-writer skill?**

It is not. The grant-rfp-writer skill in Anthropic's Small Business plugin says to put each expiry on the calendar with at least 60 days of lead time. That applies to every expiring item in the organization profile: the SAM.gov registration, state charity registrations, insurance certificates, the audit and certifications such as 8(a) and HUBZone. The skill backs the rule with a warning, in its own words: "An expired SAM registration discovered on submission day has ended otherwise-winning bids."